Tractor dealers use a parts-lookup chatbot that runs on a kubeadm cluster in the distributor's warehouse. Its developer is sketching a small credential service that would hand each pod something to prove who it is when it calls the Claude API.

The cluster can already issue that proof. Self-managed Kubernetes clusters, whether kubeadm, k3s, OpenShift or an on-premise distribution, sign an OIDC JSON Web Token (JWT) for every pod through projected service account tokens. Workload Identity Federation (WIF) on Claude Platform lets a pod authenticate to the Claude API with that cluster-signed JWT.

The developer adds a `serviceAccountToken` projection to the chatbot's pod, which writes the JWT to a mount path. On the Anthropic side, they set up a federation issuer for the cluster, a service account, and a federation rule that matches the token's claims.